**Briefing: the constraints set by the Claude Cookbooks `add-registry` command**

*Subject.* The Claude Cookbooks repository includes `add-registry`, a command file that instructs Claude to add a notebook's entry to `registry.yaml`. This briefing covers what the command specifies about tools, categories and placement.

*Tools.* The command's frontmatter, the settings block at the top of the file, contains this line:

```yaml
allowed-tools: Read,Glob,Grep,Edit
```

The list has four tools. Edit is the one the instructions name for appending the new entry to `registry.yaml`, which happens after the user has approved it.

*Categories.* Each entry gets one or two categories, and Claude is told to pick those that best match the notebook's primary focus. The choice is made from a list of 13 names: Agent Patterns, Claude Agent SDK, Cybersecurity, Evals, Fine-Tuning, Multimodal, Integrations, Observability, RAG & Retrieval, Responses, Skills, Thinking and Tools.

*Placement.* The ordering instruction reads: "Maintain alphabetical ordering by path within the file, or append to the end if unclear". The sort key is therefore the `path` field, which holds the notebook's location relative to the repository root, as in the template value `category/notebook_name.ipynb`. Adding the entry at the end of `registry.yaml` is the fallback for cases in which the ordering is unclear.